Prompt caching applies to one part of an advised coding run's cost and not the other. The agent loop is billed with caching: what a request has already sent is charged as a cache read, and what it adds is charged as a 5-minute cache write. A call to the advisor model goes uncached, so its recorded tokens set its price. Usage records from the runs and list prices supply the inputs. Anthropic's internal agentic-coding benchmark uses this method so that its per-attempt costs follow customer metering.